**Which product runs Claude agents on Amazon Bedrock?**

*I have Messages API calls working against `bedrock-mantle`. Next I want to run agents and stay on Bedrock. Is there something specific I should be looking at?*

Yes, look at Claude Managed Agents for Amazon Bedrock. That is the product for running agents on Amazon Bedrock. What you have working today is Claude in Amazon Bedrock, which serves Claude through the Messages API at `/anthropic/v1/messages` on the `bedrock-mantle` endpoint, with AWS-native authentication and billing. When the goal shifts from making Messages API calls to running agents on Bedrock, Claude Managed Agents for Amazon Bedrock is the name to search for.